**Repository-wide and local instructions both stay in context**

When a project has instructions at the top of the repository and more in the folder where you work, Claude sees all of them, and no file replaces another. The content from the topmost directory comes first, and each lower level follows until the working directory is reached, so the instructions closest to your launch point are read last. This concatenation, ordered top-down, is how Claude Code handles the `CLAUDE.md` files it discovers.